**Cache misses in a kitchen-renovation advisor**

Homeowners chat at length with a kitchen-renovation advisor built on Claude Opus 4.5. A "think harder" button raises the reasoning allowance mid-chat, and every press is followed by a cache miss on the earlier messages. A startup script meant to load the cache ahead of time, using a request with `max_tokens` of 0, doesn't work either.

Both problems come from extended thinking, the Messages API setting with type `"enabled"` and `budget_tokens`. Cached messages miss when the budget differs from one request to the next. Choose the value when the conversation starts and hold it until the end.

The startup trick is called cache pre-warming, and it is incompatible with extended thinking, because a request whose `max_tokens` is 0 can't carry a budget. Extended thinking is also deprecated: Claude 4.7 and later models answer it with a 400 error.